**Claude Code Base Action: trust model**

The Claude Code Base Action (`anthropics/claude-code-base-action`) is a thin wrapper: it installs Claude Code and runs it with the inputs that the workflow supplies. It does **not** enforce any trust boundaries on its own. Its README places the duty on the workflow author in these words: "The caller is responsible for ensuring the working directory and prompt are trusted."